Abandoning an IP asset means that its record in the portfolio register needs a new state, an emptied list of upcoming deadlines and a date. Claude is therefore directed to change the asset's `status`, clear its `next_deadlines` field and write down the date abandoned. A user might trigger this by asking for trademark TM-US-004 to be marked as abandoned. In Anthropic's claude-for-legal repository, these steps make up the status change sub-mode of the ip-legal plugin's `/ip-legal:portfolio --update` command.